**I assumed the Introhive MCP Server was a general-purpose tool for any kind of sales team. Is that right?**

Introhive describes it more narrowly than that. Its listing in the Claude marketplace calls the Introhive MCP Server "purpose-built for professional services firms," so those firms are the audience it was designed around. For such a firm, Introhive says the server gives Claude real-time access to the firm's collective relationship network. The word "collective" matters here: the network in question belongs to the firm as a whole, which matches the plugin's tagline about "firm-wide relationship intelligence." The claim of real-time access is Introhive's own, made in its marketplace listing on claude.com.